**How to Pick Scopes for a Zoom Clips Integration**

These steps follow `granular-scopes.md`, the OAuth reference in the Zoom plugin of Anthropic's knowledge-work-plugins repository. A granular scope is the permission string that the reference lists beside a Zoom API endpoint.

1. **Start with listing.** The endpoint that lists all clips appears with three scopes: `clips:read:list_user_clips`, `clips:read:list_user_clips:admin` and `clips:read:list_user_clips:master`. No other Zoom Clips endpoint in the reference carries a `:master` scope.

2. **Add what you do to one clip.** Getting a clip uses `clips:read:clip`, and downloading it uses a separate scope, `clips:read:download_clip`. Deleting a clip uses `clips:delete:clip`, and the reference marks that delete as a soft delete. All three have an `:admin` variant.

3. **Cover collaborators if you manage them.** Use `clips:read:list_collaborator` to get the collaborators of a clip and `clips:delete:collaborators` to remove a collaborator. Both are listed with an `:admin` variant as well.

4. **Cover comments if you manage them.** Listing clip comments takes `clips:read:list_comments`, and deleting a comment takes `clips:delete:comment`. Each also comes in an `:admin` form.

5. **Plan for admin-level scopes if you transfer clips.** The two transfer endpoints are listed only with `:admin` scopes. Transferring clip ownership uses `clips:write:transfer_owner:admin`, and checking the status of a transfer task uses `clips:read:transfer_task_status:admin`.

As an illustration, a tool that lists clips, downloads them and shows their comments would draw on these entries:

```
clips:read:list_user_clips
clips:read:download_clip
clips:read:list_comments
```